Run the same hosted agent three times on Claude Platform, and Anthropic provisions three sandboxed containers, one per run, as the places where that agent's tools execute. The count changes only if the developer picks a `self_hosted` environment, which sends tool execution to a worker of their own. The product is Claude Managed Agents, and its name for one such run is a session.